An MCP server that issues some scopes dynamically may leave them out of its advertised list and still conform to the 2026-07-28 Model Context Protocol authorization specification for HTTP-based transports. What the specification asks, at SHOULD level, is that the server aim to build its scope sets in a consistent way. The advertised list in question is `scopes_supported`, found in the server's Protected Resource Metadata document.